**Tango plugin for Claude: just one search tool?**

No, it has four tools. Tango, the Claude marketplace plugin for searching US government contracting data, runs as a server, and its listing names these tools:

- `resolve`
- `search`
- `search_opportunities`
- `get_details`

Two of the four have "search" in their names: `search` and `search_opportunities` are listed as separate tools. The other two, `resolve` and `get_details`, complete the set. According to the marketplace listing, the Tango server that provides these tools gives AI agents access to federal procurement competitive intelligence.